A developer debugging a resumed session finds that a pod asked for its work, sent the credential it had been started with, and was turned away. The dispatcher had restarted shortly before.

The refusal comes from `cma-dispatcher` in anthropics/anthropic-cli running with `-claim-mode direct`. On that path a sandbox pod's fetch container reads a nonce from a Secret and presents it when calling `GET /work-item`. A restarted dispatcher holds no nonces, so it re-arms a Sandbox it keeps: it writes a fresh nonce Secret and points the fetch container at that Secret.

Timing decides which nonce a pod has. One built before the fetch container was pointed at the new Secret presents a nonce the dispatcher does not hold, and it is refused. The resumed pod starts with the new nonce.